Changing a playbook preference or an escalation threshold in Anthropic's employment-legal plugin does not require opening the config file. A user can simply say something like "change my escalation threshold to Y" or "update my playbook to prefer X", and the relevant skill is said to write that change into the practice profile, the configuration built during setup. This option is described in the closing note that ends the plugin's `cold-start-interview` skill, part of the claude-for-legal GitHub repository.